A dog groomer finished closing May last week, hasn't touched June, and dreads redoing her work. The `tax-prep` skill in Anthropic's small-business plugin tells Claude to verify before re-closing. A month counts as closed when it is reconciled, has no open flagged items, and has its packet produced.

For months already closed, Claude only verifies: it confirms that the reconciliation stands and that nothing was posted after the close, then says so in one line. For months not closed, it runs the close through the `month-end-prep` skill, whose own Step 6 sign-off gate holds. For a partially closed period like hers, it closes only the open months and verifies the rest. May gets checked and June gets closed. The skill's wording is, "Do not re-run the full close on a month the owner finished last week."